**Rust SDK, Bedrock, token auth instead of `~/.aws/credentials`: what does the builder chain look like, and is the version header optional?**

Start from `bedrock::ClientBuilder::from_env()`, pass the bearer token through `.auth(...)` as `bedrock::Auth::ApiKey`, set the region, and build. This gives Anthropic's Rust SDK a client for Amazon Bedrock's `bedrock-runtime` endpoint that authenticates with the token instead of AWS credentials.

```rust
use anthropic::platforms::bedrock;

let client = bedrock::ClientBuilder::from_env()
    .auth(bedrock::Auth::ApiKey("your-bearer-token".into()))
    .region("us-west-2")
    // Required for models numbered 4.6 or lower
    .default_header("anthropic-version", "bedrock-2023-05-31")
    .build()?;
```

Whether you need the header depends on the model. For models numbered 4.6 or lower, such as `us.anthropic.claude-opus-4-6-v1`, the `anthropic-version` header set to `bedrock-2023-05-31` is required. Those models don't support API version `2026-10-21` on Bedrock, and requests that send it can return a 400 error.